**Q: If my sister texts me while the Claude Code iMessage plugin is running, does Claude read it or answer her? How would I let her in?**

Her message won't reach the assistant, and she won't get an auto-reply. The iMessage plugin's default access policy is `allowlist`, because it reads your personal `chat.db` Messages database, so senders other than you are dropped silently until you add them. To admit someone, run the access command in Claude Code with their handle:

```
/imessage:access allow +15551234567
```

A handle is either a phone number, like the example `+15551234567`, or an Apple ID email such as `them@icloud.com`. Messages you send to yourself always pass without this step.